**Q: My Claude Code mod has a little result to show, like a build status. Can I drop a line into the transcript without Claude reading it?**

Yes. Claude Code calls that a row: a line your mod adds to the transcript in the terminal, after the latest message. You add one with `$.ui.place`, which requires Claude Code v2.1.314 or later.

```javascript
await $.ui.place({ id: 'build-status' })
```

The row stays at the spot where it was placed as the conversation goes on, so it doesn't follow along to the bottom when new messages arrive. Claude doesn't see it. The call only places the row. Its content comes from a `ui.render` hook that your mod registers for the `Placed` component.